**The `EnterWorktree` tool in Claude Code**

`EnterWorktree` is the tool Claude uses to create or move into a git worktree, a separate working directory with its own files and branch, during a Claude Code session. Ask Claude to "work in a worktree" and it creates one with this tool. From inside a worktree, Claude can call `EnterWorktree` with a target path to switch directly to another worktree under `.claude/worktrees/`. The worktree it leaves remains on disk, untouched.